The Get Session Thread example response (status 200) in the Claude API's Managed Agents beta is a JSON object with twelve top-level fields: `id`, `agent`, `archived_at`, `created_at`, `parent_thread_id`, `session_id`, `stats`, `status`, `type`, `updated_at`, `usage` and `workflow_run_id`. Three of them, `agent`, `stats` and `usage`, are nested objects. Together the fields describe one execution thread within a session.